Yesterday's security export at Dmitri's engineering consultancy included administrators' notes. Today every note is missing, and his sync script is about to overwrite the saved copies with blanks.

The script reads the Compliance API's security posture endpoint, `GET /v1/compliance/organizations/{organization_id}/security_posture`. Today's response has `comments_status` set to `unavailable`, which means that attestation comments could not be read for this response. An attestation is a person's saved record about a control, and its `comment` is null whenever the status is not `available`. The blanks therefore say nothing about what was written.

A later request may succeed, but some causes persist, for example when the organization's customer-managed encryption key cannot be used. Dmitri caps his retries and guards the write in Python, where `save_comments` is his own function:

```python
if posture["comments_status"] == "available":
    save_comments(posture["controls"])
```